**How to get a vendor review before your practice profile is set up**

The vendor-agreement-review skill, in the commercial-legal plugin of anthropics/claude-for-legal, depends on a practice profile stored at `~/.claude/plugins/config/claude-for-legal/commercial-legal/CLAUDE.md`. Claude is directed to open that file ahead of the contract, because the playbook inside it records your team's own standard positions rather than market ones, the fallbacks you have accepted before, the terms you never accept, who approves what, and the single deal-breaker to look for first.

If the file is missing or still holds placeholders, the skill has Claude offer you two choices.

1. **Configure the profile.** Run the interview below, which the skill describes as taking 2 minutes. The review is then tailored to your playbook.

   ```
   /commercial-legal:cold-start-interview
   ```

2. **Say "provisional".** The review runs against generic defaults, and every output is tagged `[PROVISIONAL — configure your profile for tailored output]`, so you can see what it does before committing.

After you choose the second path, expect the following under the skill's instructions:

- The defaults are a middle risk appetite, the lawyer role, US jurisdiction and no playbook.
- With no configured positions to match against, Claude is to flag common vendor-contract risks from first principles. The skill's examples are unlimited liability, no data-breach carveout, uncapped indemnity and auto-renewal without notice.
- The reviewer note and every finding block carry a `[PROVISIONAL]` tag.
- The output closes with a note that begins "That was a generic run against default assumptions." It recommends running `/commercial-legal:cold-start-interview` to get results calibrated to your playbook, jurisdiction and risk appetite.